Replies in a flight-school quiz app are brief, so its developer set one small output limit for every call to Claude. The call that condenses a long study session inherits that limit and keeps coming back without a summary.

That call is on-demand compaction, a Claude API beta (header `compact-2026-09-04`) that returns a signed `compaction` block summarizing the conversation. Its `max_tokens` value bounds the entire call, and any thinking that happens ahead of the summary is spent from the same allowance. Reaching the limit yields no summary. Anthropic's examples give this request 16,000 tokens, as in this Python call:

```python
summary = client.beta.messages.create(
    model="claude-opus-5-6",
    max_tokens=16000,
    betas=["compact-2026-09-04"],
    messages=history,
    compaction={"type": "summarize"},
)
```

Quiz turns can keep their own smaller limit. The parameter is spelled `maxTokens` in the Java and PHP SDKs and `MaxTokens` in the C# and Go SDKs.